**New to this. If someone on our network uses a Claude for Government account from a tenant we haven't allowed, do they log in first and then get kicked out?**

No, they are stopped at the sign-in screen. Claude for Government runs its tenant restriction check during sign-in as well as on later requests, comparing the user's tenant with the allowlist that your proxy sends in the `Anthropic-Allowed-Tenant-Ids` header. A person signing in to an unlisted tenant sees the refusal before authentication completes, on a page titled **This account isn't permitted from this network**. That page tells them to use an authorized account or contact their IT administrator.